A general counsel has just hired a new lawyer to support the product teams. The department has years of earlier launch reviews, and she wants the newcomer's tooling to reflect how the company has actually judged risk.

In the Product Legal plugin from the Claude marketplace, the skill for this is cold-start-interview. It does three things: it connects to the user's launch tracker, reads past reviews, and learns the user's risk calibration. The listing says to use it on a fresh install or when onboarding product counsel, so her situation matches directly.

That calibration matters because other Product Legal skills work from it. The launch-review skill reviews launches against it, and is-this-a-problem pattern-matches quick questions against it. Once cold-start-interview has been run, single changes can be made later through the customize skill without repeating the whole interview.